# Recipe: a smoke check for file uploads with the Anthropic Java SDK

To confirm that a Java deployment can upload to the Claude API, send a tiny text file and report what happens. No fixture on disk is required, because the Anthropic Java SDK accepts in-memory bytes through a `ByteArrayInputStream`.

```java
AnthropicClient client = AnthropicOkHttpClient.fromEnv();

FileUploadParams params = FileUploadParams.builder()
    .file(
        MultipartField.<InputStream>builder()
            .value(new ByteArrayInputStream("content".getBytes()))
            .filename("document.txt")
            .contentType("text/plain")
            .build()
    )
    .build();

try {
    FileMetadata metadata = client.files().upload(params);
    System.out.println("Upload succeeded");
} catch (AnthropicServiceException e) {
    System.out.println("API error, retry-after: " + e.headers().values("retry-after"));
} catch (AnthropicException e) {
    System.out.println("Request failed: " + e);
}
```

Reading the three outcomes:

1. **Success.** `client.files().upload(params)` returns a `FileMetadata`. That class and `FileUploadParams` both come from `com.anthropic.models.files`.
2. **API error.** The API answered with an error response. Every exception of this kind extends `AnthropicServiceException`, which exposes the response's headers. `values("retry-after")` returns a list.
3. **Other failure.** A connection failure also arrives as a subclass of `AnthropicException`, so the broader class is caught last.

The compiler will not ask for either `catch` block, since these exceptions are unchecked.

To extend the check to other inputs, swap the argument of `value(...)` and adjust the name and content type. A local file comes from `Files.newInputStream(Paths.get("/path/to/file.pdf"))`, and a remote one from `URI.create("https://example.com/path/to/file").toURL().openStream()`.